The card machine at Farida's pharmacy counter has started failing during the lunch rush. She also keeps meaning to arrange a regular business report instead of pulling numbers by hand. She would like to handle both from a conversation with Claude.

The Pine Labs One connector, which links Claude to a merchant's Pine Labs account, covers more than viewing data. Merchants can use it to raise support tickets, so Farida can report the faulty terminal, and she can later view the status of that service ticket. The connector also lets merchants manage PineAI agents, chat sessions and scheduled business reports, which takes care of her recurring report. These actions stop short of moving money: Pine Labs One does not initiate payments, refunds, payouts or transfers of funds.